Rotating or revealing a tunnel token, registering or archiving a CA certificate, and creating, listing, getting, or archiving tunnels are all MCP tunnels API operations on Claude Platform. A job that performs them with a Workload Identity Federation token needs its federation rule to grant the tunnels scope. Rules started from the Claude Console's create-tunnel modal window arrive with that scope locked in. Its identifier is `workspace:manage_tunnels`.